**Is there a separate container image I have to pull to provision an MCP tunnel's certificates?**

No extra image is needed. MCP tunnels on Claude Platform are in research preview, and their setup component is the `setup` binary bundled inside the `mcp-proxy` image. How you invoke it depends on your deployment. Under Docker Compose you call it yourself, naming a subcommand:

```
docker compose run --rm setup <subcommand>
```

The subcommands are `init`, which provisions the tunnel and its certificates, and `renew-cert`, which issues a fresh server certificate. On Kubernetes with Helm you can rely on the chart, whose hooks and CronJobs run the binary for you.